An office supply ordering assistant uses Claude to move through a vendor's desktop client. The path to a finished order includes a cookie banner, a terms of service checkbox, and a payment button, and the developer's loop currently executes whatever click arrives.

Anthropic's precautions for the computer use tool call for a person at those points. A human should confirm decisions that might have meaningful real-world consequences, along with any task that requires affirmative consent. Accepting cookies, completing financial transactions, and agreeing to terms of service all belong in that second group, so all three steps in this order flow qualify. Computer use is client-side: with `computer_toolset_20260801`, Claude requests an action in a `tool_use` block and the application runs it. The developer can therefore pause there and ask the buyer for approval before continuing.